**Saving a Managed Agents session file to disk in PHP: does `download()` want a named `fileID:` argument, and do I need extra steps before writing the result?**

Pass the ID positionally, then write the return value as is. `$client->beta->files->download()` in the Claude PHP SDK takes the ID of a file from the session's listing, and its result goes directly into `file_put_contents()`:

```php
$files = $client->beta->files->list(
    scopeID: 'sesn_abc123',
    betas: ['managed-agents-2026-04-01'],
);
$content = $client->beta->files->download($files->data[0]->id);
file_put_contents('output.txt', $content);
```

The `list()` call supplies the ID: `scopeID:` is the session's ID and `betas:` names the Managed Agents beta. This snippet saves the first listed file as `output.txt`.